**Should I repeat my house style rules to make them stick?**

*With Claude Fable 5.2 I planned to be extra strict, including a firm ceiling on how long any sentence may be.*

Compliance isn't the likely problem, since Claude Fable 5.2 follows style rules closely. The risk runs the other way: a hard limit on sentence length can make the model's prose choppy, because it honors the limit.

Before you ship that ceiling, generate a few samples and read them for flow. The same check applies to prompts written for earlier models. A sentence-length cap carried over unchanged can produce choppy text on Claude Fable 5.2 even though none of your code changed.